An operations manager at a software consultancy keeps all of the firm's Claude Code policy in the claude.ai admin console. When teams began using Claude Tag, she assumed the same rules would follow, since those sessions also run in the cloud.

They don't follow. Claude Tag sessions run in cloud environments, yet they don't receive server-managed settings, which is the policy Claude Code fetches from the admin console or a gateway. One device-style source still reaches them in one case: when a Claude Tag session runs in a self-hosted environment, it reads the managed settings file in the runner image. If her firm self-hosts, placing `managed-settings.json` in that image is how managed policy gets to those sessions. Claude Tag itself is configured separately, in the Claude Tag admin settings.